Law&Company, the South Korean maker of the AI legal assistant SuperLawyer, selected Claude after evaluating multiple AI models. Anthropic's case study gives two reasons: Claude's performance in Korean legal documentation and its technical capabilities. CEO Bon-hwan Kim said of Claude: "Its advanced knowledge and understanding of legal matters, combined with extensive training in Korean enables it to outperform other models in producing high-quality legal writing."